**Which field decides how to parse an advisor's answer?**

Three different outcomes can follow when the model handling a Claude API request consults a second model through the beta advisor tool. Readable advice brings `text` and `stop_reason`. Encrypted advice brings `encrypted_content` and `stop_reason`. A failure brings `error_code`. These payloads are typed `advisor_result`, `advisor_redacted_result` and `advisor_tool_result_error`, in that order. All three sit in the `content` of an identically typed wrapper, so a parser that stops at the wrapper cannot tell them apart. The value to switch on is the type of `content`, and the wrapper around it is always `advisor_tool_result`.